**Q: The Bedrock tests in anthropic-sdk-ruby fail on my laptop with region and profile lookup errors, though I changed nothing related. Are they calling real AWS?**

Live tests against real cloud providers run only when `ANTHROPIC_LIVE=1` is set. The likely cause is local configuration: the Bedrock/AWS unit tests read ambient AWS state, meaning your `AWS_*` environment variables and `~/.aws` profiles. When they fail locally on region, profile or credential lookup, the repository's CLAUDE.md says to run them with `AWS_*` unset and both AWS files pointed at `/dev/null`. After unsetting those variables, a single file runs like this:

```sh
AWS_CONFIG_FILE=/dev/null AWS_SHARED_CREDENTIALS_FILE=/dev/null bundle exec rake test TEST=test/anthropic/…_test.rb
```